**Bulk-added 150 plugins to a Claude Tag Bundle and the Activity Feed shows 100. How do I detect this in code?**

Read `plugin_ids_incomplete` on the `ccr_agent_proxy_profile_updated` event first. `plugin_ids_added` and `plugin_ids_removed` each stop at 100 plugins, and a cut list sets the flag to `true`. The flag is also `true` when a removed entry wasn't a valid plugin ID, or when your organization uses a customer-managed encryption key or couldn't be checked for one. In that last case both lists can be empty.

Handle a missing flag separately: an event with no `plugin_ids_incomplete` value doesn't name the changed plugins. For the current set, read the Bundle's plugin list with the Claude Tag API (beta, Claude Enterprise organizations only).